A real vulnerability that your list describes in just a few words has a higher chance of being rejected when Claude Code triages that list. For this reason, go through the rejected findings yourself after running `/claude-security triage`. The Claude Security plugin's Vulnerability Triage collects them in its report, `FINDINGS-TRIAGE.md`, under the heading **Not validated**.